Audit and activity data for a Claude Platform organization comes from a dedicated API, and holding a Console Admin API key does not unlock all of it: that key type gives partial access. On Claude Platform on AWS, the related setting can be fetched or changed through get and update on `/v1/organizations/compliance_settings`. The API in question is the Compliance API.